The `plugin.json` manifest of the sample `code-quality` plugin uses eight fields: `name`, `version`, `description`, `author`, `homepage`, `repository`, `license` and `keywords`. It comes from the standard plugin example in plugin-dev's plugin-structure skill, in anthropics/claude-plugins-official. `author` is an object with `name` and `email`, and `keywords` is an array of strings.

```json
{
  "name": "code-quality",
  "version": "1.0.0",
  "description": "Comprehensive code quality tools including linting, testing, and review automation",
  "author": {
    "name": "Quality Team",
    "email": "quality@example.com"
  },
  "homepage": "https://docs.example.com/plugins/code-quality",
  "repository": "https://github.com/example/code-quality-plugin",
  "license": "MIT",
  "keywords": ["code-quality", "linting", "testing", "code-review", "automation"]
}
```